**What counts as "the agent is done" for a C# console app driving Claude Managed Agents?** *I need a clear exit condition.*

Two events end a turn in Claude Managed Agents (beta, under `client.Beta`). One is `BetaManagedAgentsSessionStatusTerminatedEvent`. The other is an idle event whose stop reason is anything except `BetaManagedAgentsSessionRequiresAction`. Track this with a flag, because the stream can run out before either event arrives. In that case the turn is unfinished, and the client should reconnect.

```csharp
bool done = false;
await foreach (var e in stream.Enumerate())
{
    switch (e.Value)
    {
        case BetaManagedAgentsSessionStatusIdleEvent idle:
            done = idle.StopReason.Value is not BetaManagedAgentsSessionRequiresAction;
            break;
        case BetaManagedAgentsSessionStatusTerminatedEvent:
            done = true;
            break;
    }
    if (done) break;
}
if (!done) throw new IOException("The stream ended before the turn did; reconnect.");
```

Here `stream` is the session's event stream, opened through `WithRawResponse.StreamStreaming`.